An ID token from a refresh, in signing in with Claude (a Beta Service), is returned whenever the scopes of the refresh include `openid`. It identifies the same person as the original sign-in through an unchanged `sub`, the stable identifier for the person's Claude account within your OAuth app. Four claims that a sign-in's ID token can carry are left out: `nonce`, `auth_time`, `email_verified`, and `amr`. Because `nonce` is absent, your app must skip the `nonce` check when it handles this token.